When Claude needs a particular set of instructions for one kind of task, perhaps with scripts and resources alongside them, those materials can be packaged in one directory that Claude loads dynamically. One file in the directory states the circumstances for activating the package and the instructions Claude then follows. In claude.ai and the Claude desktop app, this package is called a skill, and the file that governs its activation and instructions is `SKILL.md`.